**If I ask Claude to recap a sales demo through the Claap plugin, it works from a summary and doesn't read the full transcript, right?**

Yes. When a user of the Claap plugin asks what happened on a call, Claude reads the AI summary of that call, not the whole transcript. Claap is a service that records sales calls and syncs emails, and its listing in the Claude marketplace gives this sample request: "Summarise yesterday's demo with Contoso and list the next steps." For a prompt like that, the recap and the next steps are drawn from Claap's AI summary of the recording.